A dashboard that will go into a meeting, or to a non-technical stakeholder, can be delivered as an Excel file in Claude for Legal. The same option suits `tabular-review`, `renewal-tracker` and `entity-compliance`. Two conditions come with it: use the existing Excel output spec, and apply the formula-injection defense against attacker-controlled cell content. Anthropic's dashboard template, `references/dashboard-template.md` in the claude-for-legal repository, marks this format as optional.